When a Claude Academy lesson arrives in a Claude conversation as only a summary, objectives, and outline, that lesson is either a quiz or members-only, and its text is available by following the link to academy.claude.com. Other lessons come through complete, as do tutorials and use cases, while a course yields its summary, objectives, and lessons in order. This is how the Claude Academy connector's `get_content` tool behaves when it reads one item by Academy path or URL.